At a logistics company, Deepak keeps emailing staff a long block of text describing the incident postmortem template, and half of them forget to paste it into Claude. He wants everyone to have it automatically. Owner provisioning in Claude Enterprise fits this need. The template is packaged as a skill, a folder of instructions, scripts, and resources that Claude loads when a task calls for it. An Owner uploads the skill, and it appears in every member's skills list, enabled by default. Members can still toggle it off for themselves. Deepak needs the right permission: only Owners, and anyone whose role has Libraries set to "Can manage", can add or remove provisioned skills. Skills also require Cloud code execution and file creation, plus Skills, to be turned on in Organization settings.